**Q: I use Claude Code in VS Code and my sidebar has turned into one very long pile of sessions. Is there anything like folders? Ideally I wouldn't have to move them one by one.**

There is: session groups. Claude Code 2.1.229 (August 12, 2026) added them to the VS Code sidebar. Right-click in the sidebar to create a group, rename one or delete one.

Bulk moves are covered too. Cmd-click or Ctrl-click, or Shift-click, to pick several sessions and move them at once, so sorting a long list into groups doesn't have to happen one session at a time.